`anthropic-version` carries the API version on a direct HTTP request that calls Claude through the Claude API, with a value such as `2026-10-21`. It is required on every such request. So is `content-type`, whose value is `application/json`.

```http
anthropic-version: 2026-10-21
content-type: application/json
```

The version shown here is an example value. Anthropic's client SDKs send both headers automatically.